Noor leads a software team that uses Claude Code heavily before releases. She saw the prepaid balance running low, asked finance to top it up by bank transfer, and is puzzled that the balance looks unchanged an hour after the transfer went out.

Her company is on a self-serve Claude Enterprise plan, where usage is paid for with credits purchased upfront. An organization on ACH can use ACH for both kinds of payment: its subscription invoices and its credit purchases. Credits bought with ACH, however, aren't added to the account until the payment settles. Noor's top-up will appear once settlement happens. For future releases, she should ask finance to send ACH credit purchases ahead of the busy period, before the balance gets low.